**I usually paste ticket numbers and a short note on how we built each feature into our customer emails, so people see the work. Is that what the stakeholder-update skill in Anthropic's product-management plugin recommends?**

No, it advises the opposite for customer updates. The skill's tip reads: "No internal jargon. No ticket numbers. No technical implementation details." It also asks the writer to frame everything around what the customer can now do, and to leave out the story of what the team built. Links to tickets and pull requests have a place in the skill's engineering team update, where engineers want to click through for details. A customer update instead states each feature's benefit in customer terms.